**From under three cents to two dollars in one turn**

On Claude Fable 5.1, a turn that read a cached prompt slightly above 100,000 tokens cost $0.026 USD, while one particular turn cost $2.01. Anthropic's October 2026 figures show the same jump elsewhere: $0.020 to $0.80 on Claude Opus 5.5, $0.010 to $0.40 on Claude Sonnet 5.5, and $0.005 to $0.10 on Claude Haiku 5.5 at long context prices. The expensive turn is the first request to use the 1-hour prompt cache duration, with a new turn added, in a conversation previously cached at 5 minutes.